Three regional teams at a 3D-printing service share one quoting agent, but each reaches Claude differently. One uses the Claude API, one uses Claude Models on Google Cloud (Anthropic managed), and one uses Claude Platform on AWS. All three want the agent to keep answering customers while a slow mesh-repair tool runs.

Async tools in Claude Managed Agents fit this goal, because they let the agent keep working and respond to messages during its tool calls. The feature is in beta on all three platforms, in each case through the Managed Agents API. Each team sends the beta header `managed-agents-2026-04-01` and sets this field when it creates a session:

```json
"async_tools": {"type": "enabled"}
```

The supported models depend on the platform. The Claude API and Google Cloud list 14 models, while AWS lists 11, so the teams should pick a shared model that appears on both lists.